`devexpress-winforms-accordion` is a skill in the Dx Winforms plugin that DevExpress offers in the Claude marketplace. DevExpress describes it as an expert skill for the WinForms AccordionControl. The control's full name is `DevExpress.XtraBars.Navigation.AccordionControl`, and it comes in the `DevExpress.Win.Navigation` NuGet package. Among the topics the skill covers are creating accordion menus and populating them.